`client.messages.create` in the Anthropic Python SDK is called twice in the tool-based search results pattern. Call one sends the user's question with `tools=[knowledge_base_tool]`, a custom search tool definition. Call two resends `messages` after appending Claude's assistant turn and a user message whose `tool_result` holds citable `search_result` blocks. Below, `tool_use` is Claude's tool call and `results` is the list of blocks.

```python
client = Anthropic()
response = client.messages.create(
    model="claude-opus-5",
    max_tokens=1024,
    tools=[knowledge_base_tool],
    messages=messages,
)
messages.append({"role": "assistant", "content": response.content})
messages.append({"role": "user", "content": [
    ToolResultBlockParam(type="tool_result", tool_use_id=tool_use.id, content=results)
]})
final_response = client.messages.create(
    model="claude-opus-5", max_tokens=1024, messages=messages
)
```